The accepted values of Voyage AI's `output_dtype` parameter, which sets the data type of returned embeddings on supported models, number five:

- `float`
- `int8`
- `uint8`
- `binary`
- `ubinary`

A request that leaves the parameter unset gets `float`. Each embedding then arrives as a list of 32-bit (4-byte) single-precision floating-point numbers, the format with the highest precision and retrieval accuracy. The other four values are quantized, lower-precision formats, and support for each data type varies by model.